**A thread that began without the wait tool**

Forgetting the wait tool at the start of a message thread can't be patched in the next turn. Running and late results for async tools need a wait tool entry in `tools`, yet the Claude Messages API doesn't let a thread's continue request carry that parameter. The way forward is to replay the conversation: send it again as a new create request and declare the wait tool there.